**Q: My assumption is that an Anthropic service account carries its own authorization, so it's a bundle of credentials and access grants in one object. Have I got that right?**

No. The Anthropic Terraform provider's documentation for the `anthropic_service_account` data source describes it more narrowly: "A service account is a pure identity: name + org." It is a named non-human identity, made up of a name and the organization it belongs to. Authorization lives on whatever references the service account, and the documentation names federation rules as what does the referencing. When you want to know how a service account is authorized, look at the federation rules that point to it. The provider is in public beta, and its details may change.